**Q: I've managed Azure resources for years. Claude Code reports `The model <model> is not available on your foundry deployment`, with my model's name filled in. I do have Claude deployed in that resource, so what is it complaining about?**

Having some Claude deployment isn't enough if the names differ. This error can mean the model name the Claude Code CLI sent matches no deployment in your Microsoft Foundry resource. `DeploymentNotFound` and `There's an issue with the selected model` can point to the same mismatch.

Compare the name in the message with your deployment names. If yours differs, set or pin the model to the existing deployment's name, using the variable for that model family: `ANTHROPIC_DEFAULT_OPUS_MODEL`, `ANTHROPIC_DEFAULT_SONNET_MODEL` or `ANTHROPIC_DEFAULT_HAIKU_MODEL`. If the model you want has no deployment, create the missing one.